**Troubleshooting: redeploying an old server release of self-hosted Claude Managed Agents**

These entries cover a rollback in which you start the old release against a database that the upgrade has migrated.

**`$server` is empty (Kubernetes).** This command looks up the server's Deployment name, which later commands use:

```bash
server=$(kubectl -n cma-server get deployment -l anthropic.com/role=server -o jsonpath='{.items[*].metadata.name}')
```

When `echo "$server"` prints nothing, confirm that `kubectl` points to the right cluster.

**The migration log shows the wrong release.** Read the log from another terminal while Helm is waiting on the server chart:

```bash
kubectl -n cma-server logs job/$server-migrate
```

The number after `binary:` identifies the release. You want the old release's number. If the new one appears, run the command again.

**The migration log is gone.** The log of a failed migration disappears. Repeat the server deployment from the old archive's top directory, and read the log during the wait:

```bash
helm upgrade cma-server kubernetes/server/chart --namespace cma-server -f cma-server-values.yaml --wait
```

**Servers stay stopped.** With autoscaling, the usual `helm upgrade` doesn't start servers that you stopped. Autoscaled servers have their own two-step start procedure.

**The log contains `cannot downgrade`.** Abandon the redeploy and restore a database backup. On Kubernetes, the text appears in the migration log, and you wait for Helm to fail before moving on. On Docker Compose, run `docker compose logs` after the old stack fails to start and look for it there.

**Unsure when to deploy the sandbox chart.** Do it only after the server's Helm command succeeds, once per environment, substituting that environment's release name, namespace and values file:

```bash
helm upgrade cma kubernetes/chart --namespace cma -f cma-values.yaml --wait
```